**Q: We want to run computer vision on participants' video in our Windows app built on the Zoom Video SDK. That's a job for raw frames rather than the Canvas API, right?**

Yes. The Zoom plugin's Windows Video SDK skill (`video-sdk/windows`, in anthropics/knowledge-work-plugins) names computer vision processing as one of the cases for the Raw Data Pipe, the approach in which your application receives raw YUV420 frames and renders them itself. Its full list of reasons to use raw data has five items:

- adding video filters or effects
- recording to custom formats
- computer vision processing
- custom compositing
- streaming to non-standard outputs

For a standard application that only needs to display participants, the skill recommends the Canvas API, where the SDK renders straight to your window.